**Q: Once Claude has written the Excel file with the dcf-model skill, is there a checking step before it hands the model over?**

Yes, and the dcf-model skill in Anthropic's anthropics/financial-services repository marks it mandatory for standalone .xlsx files; inside a live Excel session using Office JS, Excel calculates natively. After creating or modifying the file, Claude is told to recalculate all formulas with the `recalc.py` script from the `xlsx` skill:

```bash
python recalc.py [path_to_excel_file] [timeout_seconds]
```

The skill's own example is:

```bash
python recalc.py AAPL_DCF_Model_2025-10-12.xlsx 30
```

If the script reports errors, Claude must fix all of them and re-run it until the status is "success" before delivering the discounted cash flow model.